**Getting a cited report from Claude**

A person who wants a thorough report with citations to its sources, and not just a quick answer, should use the Claude feature called Research. That kind of output fits deeper work such as analyzing the roles and employers on a career plan. The feature gathers its material from the person's tools as well as the web, and the switch for it sits in the chat bar under the (+) menu.